The brand-guidelines skill in Anthropic's anthropics/skills repository handles non-text shapes by giving them the brand's accent colors. It cycles through three of them: orange (`#d97757`), blue (`#6a9bcc`) and green (`#788c5d`). According to the skill, this approach "Maintains visual interest while staying on-brand", so shapes vary in color while drawing from Anthropic's own accent palette.